# Worked example: one member's week of Claude Tag daily briefs

Priya is a full member of a Slack workspace paired to a Claude organization. She hasn't connected a Claude account. The restriction toggle is off, direct messages are allowed and Claude Tag is on for the workspace, so her one-to-one DMs with Claude can bill to the organization.

**Day 1.** She opens Claude's DM for the first time. The greeting offers a short brief each morning and a wrap at the end of each day, with **Start** and **No thanks** buttons. She selects **Start**. Two scheduled messages are set up, which read Slack only and bill to the organization, and her 7 days begin. With **No thanks**, nothing would have been scheduled or started, and the 7 days would have begun with a message she sent later.

**Days 3 and 4.** An Owner turns off **Allow direct messages**, then turns it on again two days later. Priya hasn't reached a limit, so she can DM Claude again and her briefs resume. The two days are not added back, because the 7 days keep counting while a control is off.

**Along the way.** Her briefs and her questions fall inside the same three per-member limits: 7 days from the first DM billed to the organization, $50 of usage (or the **Default spend limit** when that is lower), and 50 sessions. Suppose she has used $12 and 15 sessions, with a Default spend limit above $50. Time is the limit she reaches first, and one limit is enough.

**After the 7 days.** Claude tells her: "Your daily briefs are paused. Connect your Claude account to keep them going."